**`isDesktopExtensionEnabled`: `false` versus unset**

`isDesktopExtensionEnabled`, the Claude Desktop managed-configuration key that allows desktop extensions, treats plugins differently depending on whether it is explicitly `false` or simply unset. An explicit `false` also stops the `.mcpb` bundles that plugins ship, and that includes the organization's own plugins. In a third-party (3P) deployment, leaving the key unset does not stop those bundles. When a bundle's server is stopped, hooks still run, but they cannot check actions through that server, and by default those actions go ahead.